**A vet clinic's helper that hesitates over vaccination records**

The reception chat at a veterinary clinic runs on `claude-sonnet-5-6` through the Claude Messages API. It can look up a pet's vaccinations, yet it often skips the lookup or runs it when an owner only wants opening hours. The developer explained the function in six words: "Gets vaccine data for a pet."

That short text is the first thing to fix. In a tool definition, the `description` field is the plain text Claude reads about the tool, and it is by far the most important factor in tool performance. The more context it carries, the better Claude determines when to call the tool and how. Aim for at least 3–4 sentences for every tool, and write more when a tool is complex. For the clinic, those sentences cover what the lookup returns, which questions call for it, which do not, and what each parameter means.